# How the Code Review Plugin Examines a Pull Request

The Code Review Plugin, kept at `plugins/code-review` in Anthropic's `claude-plugins-official` GitHub repository, automates pull request (PR) review. It launches several specialized agents in parallel, and each one audits the changes independently from its own perspective. Confidence-based scoring then removes false positives, meaning reported problems that are not real, so that only high-quality, actionable feedback is posted.

The plugin's `/code-review` command works through seven steps:

1. It checks whether the PR needs a review.
2. It gathers the relevant CLAUDE.md files, which hold the repository's guidelines.
3. It summarizes the changes in the PR.
4. It launches 4 review agents in parallel.
5. It gives each issue a confidence score from 0 to 100.
6. It discards issues that score below 80.
7. It outputs the review.

The fourth step divides the work by perspective. Agents #1 and #2 both audit the PR for compliance with CLAUDE.md. Agent #3 scans for obvious bugs, and it concentrates on the changes themselves rather than on problems that existed before the PR. Agent #4 analyzes git blame and history to find issues that depend on context.

The fifth and sixth steps decide what a reader finally sees. An agent's finding does not reach the review merely because it was raised. It must also score 80 or higher, and anything under that threshold is filtered out to reduce false positives.